A Model Context Protocol (MCP) client can declare support for the Tasks extension and still be handled exactly like a client with no task capability. This happens when the negotiated protocol version is `2025-11-25`, because the extension has no definition under that version. SEP-2663, created on 2026-04-27, makes the rule mandatory: under `2025-11-25` a server MUST NOT regard tasks as enabled on the strength of the extension's capability, `io.modelcontextprotocol/tasks`.